An admin at a legal-research startup is connecting AWS accounts to Anthropic so that law firms' Claude requests on Amazon Bedrock aren't stored. A phone call interrupted his first attempt, and on the second the portal said the account belongs to a different organization.

These failures occur at the linking step of zero data retention (ZDR) for end customers on Amazon Bedrock, and each has its own fix:

| Problem in the Verification Portal | What to do |
| --- | --- |
| The 10-minute window expired | Request access in AWS again |
| Account linked to another organization that holds the user profiles | Request access in AWS again and sign in to that organization |
| Account linked to another organization without the user profiles | Contact the Anthropic account team |
| The terms don't appear | Contact the Anthropic account team |

For his second error, the deciding question is which organization holds the startup's user profiles.